**60 minutes or 10 minutes: how long an unused simulator stays on**

An unused simulator that the desktop app booted normally lasts about 60 minutes, shutting down once Claude is idle across all local sessions; being visible in a pane counts as use. The wait can drop to about 10 minutes for all but the most recently used device when attached devices reach one per 8 GB of memory, with a services-off simulator counted as half. A running Device Hub or Apple Simulator app prevents the shutdown. These idle rules belong to Claude Code Desktop's iOS Simulator pane (macOS public beta) and need Claude Desktop v19.9903.0 or later.